When a system's behavior is trusted but its stack is the problem, the job is to rewrite it on a different stack while holding behavior fixed, as in a move from COBOL to Java. Defining the end state for such a project means naming a runtime version and package set, as a same-stack uplift would require, and also the language, frameworks and architectural conventions that the new code has to follow. Of the three types in Anthropic's September 2026 guide to AI-driven code modernization, this is the one called a transform.